**Choosing SSH or HTTPS for your marketplace users**

If your users authenticate with SSH keys, give them an address shaped like `git@host:path.git`. If they have stored HTTPS credentials, give them one like `https://example.com/repo.git`. GitHub's `owner/repo` shorthand leaves the decision to Claude Code, which first tries `ssh -T git@github.com` and uses SSH when that works. Failure of either the probe or the SSH clone usually, though not always, results in an HTTPS clone. All three forms are arguments to `/plugin marketplace add`.